A planner readying an estate conversation wants to know who is named to inherit each of a widower's accounts. She notices that a recurring transfer goes to his son and wonders whether that settles it.

It does not. According to the Schwab read rules in Anthropic's Claude for Financial Advisors plugin, Schwab reports no account beneficiaries. Claude is told to mark every beneficiary field with this exact text:

```
— not available (Schwab doesn't report account beneficiaries)
```

The son's name appears on a money-movement instruction, and the rules say such a name is the payee of that instruction. It is never an account's beneficiary. The transfer tells the planner who receives that payment, and the beneficiary fields stay marked as not available.